**Why a single request header can hide another group's provider in Claude Desktop 3P**

An admin gives a group its own inference provider connection, yet some members still reach the organization-wide provider, now with one extra request header. Those members also belong to a higher-ranked group whose policy adds that header. In the Enterprise Admin Console, any connection setting counts, not only **Inference provider**, so the header-only policy decides the connection. The lower-ranked permission policy's connection and model settings are then ignored entirely for users in both groups.